**Five questions for sizing an `anthropic` Python SDK 1.x upgrade before scheduling it**

Version 1.x is a small step from the last 0.x release, with no method restructured. How much a given project has to change depends on what it uses. These questions can each be answered with a text search.

1. **Does it use a removed generation feature?** The Text Completions API is gone, so look for `completions.create`, `HUMAN_PROMPT`, `AI_PROMPT` and `max_tokens_to_sample`. The sampling parameters `temperature`, `top_p` and `top_k` are gone too. Count only the uses that reach an Anthropic SDK call.

2. **Does it handle streams in one of two listed ways?** Count `.parse(` calls with `stream=`, which point to `messages.parse(stream=...)`. Add `isinstance(` tests of message streams against `Stream` or `AsyncStream`.

3. **Does it run on Bedrock or compact in the tool runner?** Each `AnthropicBedrock(` or `AsyncAnthropicBedrock(` is a client that may lean on the old region fallback. Each `compaction_control` marks client-side tool-runner compaction.

4. **Who owns monitoring?** Instrumentation that patches `httpx` loses sight of SDK requests without reporting an error, because 1.x uses the fork `httpx2`. If `HTTPXClientInstrumentor`, `opentelemetry.instrumentation.httpx` or Sentry's `HttpxIntegration` appears, bring that owner into the plan.

5. **Is Python 3.9 still declared anywhere?** The minimum is 3.10. Search `requires-python`, `python_requires`, `python-version`, `py39` and `3.9` in manifests, and also in CI config, `tox.ini`, `noxfile.py`, `.python-version` and any `Dockerfile`. A match needs a decision from the project's owner. On 3.9, `pip` keeps resolving the last 0.x release.